**Q: My Zoom RTMS bot keeps giving up before it ever connects on our congested office network. Which knobs should I turn?**

Look at the two initial-connection settings. The RTMS bot example in the `rtms` skill of the Zoom plugin, a partner-built Claude plugin in anthropics/knowledge-work-plugins, covers both (RTMS is Zoom's Real-Time Media Streams). `connection_max_attempts` defaults to 5; the example says to raise it for slow or congested networks and lower it when you need failures detected quickly. `connection_retry_delay_ms` defaults to 5000 (5 seconds); raise it when network latency is high and lower it on a local, low-latency network. For congestion, start by raising the attempt count. Both values can be set through the environment variables `RTMS_CONNECTION_MAX_ATTEMPTS` and `RTMS_CONNECTION_RETRY_DELAY_MS`.